**Decision guide: where and how should an MCP server run?**

Work through these questions for each Model Context Protocol (MCP) server, whether you manage one laptop or a fleet.

**Does the server need anything from the machine?** If it does not, it should run remotely, not as a local process. A server that only wraps a SaaS API is the typical case. For an organization, a centrally managed remote deployment replaces a copy on every laptop, leaving administrators one instance to patch, audit and control instead of hundreds.

**Is it still in use, and is its origin known?** A user should know every server in the client's configuration and remove the unused ones. A server that stays should come from an identifiable publisher and have a pinned version.

**Is it a third-party server?** If so, it runs isolated, in a container, sandbox or virtual machine, rather than as a bare process.

**Which files does it need?** Limit its filesystem access to specific directories. Choose read-only access wherever the job allows it.

**Does it need the network?** A server without a network need runs with egress (outbound traffic) disabled; with containers the flag is `--network=none`. A server that does need the network should have a known list of destinations.

**Is the machine managed by an organization?** In that case the isolation choice should not rest on each user's initiative. Administrators decide on a default runtime posture, meaning a standard way for servers to run on managed machines, and document it. An example wording is "third-party servers run in containers with no home-directory mounts".